**Following a draft that Claude wrote, from Slack**

After Claude opens a draft pull request for you, there's no need to keep checking GitHub for CI outcomes or reviewer activity. Both can show up as messages in the Slack thread where you made the request, and you visit GitHub only once the change is complete and needs your review. The feature behind this is the pull request subscription in Claude Tag, which treats Claude's own pull requests exactly like those opened by teammates, in repositories that an admin has granted to the channel.